A skill's `SKILL.md` file on a self-hosted Claude Managed Agents server can have, by default, a `name` of up to `64` characters and a `description` of up to `1024`. Operators who need longer names can raise that limit as far as `255` through `skills.max_name_chars`, whose environment variable is `CMA_SKILLS__MAX_NAME_CHARS`. The description length is adjusted with `skills.max_description_chars`, or `CMA_SKILLS__MAX_DESCRIPTION_CHARS`.